**I overrode a param for one call, it stopped, and now I want the resume back on my thread's original value. `setMessagesParams()` seems to do nothing. Why?**

A tool runner's `setMessagesParams()` doesn't count that as a change. On a message thread (beta) in the Anthropic TypeScript SDK, resuming (with `resumption` enabled and the `resumption-2026-10-08` beta) reuses the stopped call's params unless you change them. Two cases go unnoticed by `setMessagesParams()`: returning to the thread's own value, and editing a value in place, such as mutating an object you already passed. For both, use `thread.update()`.

Expect limits even then, since the API rejects a resume that changes most params.